**Splitting a vulnerability search across entry points**

A real repository is a bigger job than the 45-line sample that the Claude Cookbook's vulnerability detection agent starts with. Its April 22, 2026 tutorial proposed dividing the work by entry point, taking the list from the threat model produced earlier in the pipeline. Each entry point gets its own one-shot call to `query()` from the Python Claude Agent SDK, and the target must be code that you have authorization to assess. The calls are then run with `asyncio.gather`.

```python
import asyncio
from claude_agent_sdk import ClaudeAgentOptions, query

async def find_all(entry_points, repo):
    options = ClaudeAgentOptions(
        model="claude-opus-4-7",
        cwd=repo,
        allowed_tools=["Read", "Grep", "Glob"],
    )

    async def find_one(entry):
        stream = query(prompt=f"Look for memory-safety bugs in {entry}.", options=options)
        return [message async for message in stream]

    return await asyncio.gather(*(find_one(entry) for entry in entry_points))
```